Following the speaker rather than center-cropping is what a sample request on a Claude marketplace listing asks for when converting a video to 9:16. The user phrases the instruction in plain language, giving both the new format and the framing approach. Reframing videos in this way is one of the listed uses of the Picsart Media Studio plugin.